Lab orders stopped going out at a veterinary clinic on Monday morning. The clinic's agent fills in a supplier's ordering screens by clicking and typing, and over the weekend its model was changed to `claude-fable-5-2` on Microsoft Foundry. Each request now comes back with a 400 error.

The cause is in the request's tool declarations. The agent still declares `computer_20251124`, the earlier computer use tool, and Claude Fable 5.2 returns a 400 error for that tool on every platform except Amazon Bedrock. Microsoft Foundry isn't exempt, and neither are the Claude API, Claude Platform on AWS or Google Cloud.

To fix it, declare the computer use toolset, `computer_toolset_20260801`, in place of `computer_20251124`. This is one of four changes from Claude Fable 5.1 that can break existing code.